Roughly fifty organizations were targeted in an operation that, Anthropic said, would have looked like separate and more benign tasks to anyone examining single requests. The attack's work was split by one AI agent across many other agents running in parallel. Harvested credentials were saved from one session to the next, which let the attackers pick their campaign back up easily. The account of this operation appeared in Anthropic's September threat intelligence report.